Bankers weigh a company's multiples together with its growth and margins, according to S&P Global's tear-sheet skill in anthropics/financial-services. For that reason its IB/M&A reference file, `ib-ma.md`, pairs two forward valuation rows, EV/Revenue (NTM) and EV/EBITDA (NTM), with two operating rows, Revenue Growth % and EBITDA Margin %. Those rows run across the profiled company, each of its comps (comparable companies) and a final Peer Median column. The resulting table is the Trading Comps part of the Investment Banking / M&A tear sheet.